**I've got env vars, settings, and subagent frontmatter all saying different things about Claude Code's prompt cache TTL. Which wins?**

Claude Code goes down this list and uses the first match for the time to live (TTL). A "bucket" is either the main conversation or everything else.

1. `FORCE_PROMPT_CACHING_5M=1`: five minutes for both buckets
2. The bucket's environment variable: `CLAUDE_CODE_PROMPT_CACHE_TTL` or `CLAUDE_CODE_SUBAGENT_PROMPT_CACHE_TTL`
3. The bucket's setting: `promptCacheTtl` or `subagentPromptCacheTtl`
4. For a subagent's requests, `cacheTtl` in its `experimental` frontmatter field
5. `ENABLE_PROMPT_CACHING_1H=1`: one hour for both buckets
6. The bucket's default

Items 2 and 3 require Claude Code v2.1.242 or later, and item 4 requires v2.1.248 or later. A `1h` in item 4 is ignored while your Claude subscription is using usage credits.